Technical leaders who have a few early adopters using an agentic coding tool such as Claude Code, and who want to extend that use to a whole engineering organization, face a rollout question that Anthropic calls critical. Anthropic addresses it in a guide that collects best practices for introducing these tools across an organization. That guide is titled "Scaling Agentic Coding Across Your Organization."